**Refreshes that come back without an id_token**

Okta documents that its refresh grant returns an id_token only when `openid` is requested again. For a Claude apps gateway this matters because a refresh with no id_token succeeds only if the provider's userinfo endpoint accepts the new access token. The gateway normally leaves `scope` out of refresh requests, which suits most providers, since they issue an id_token each time anyway. To resend the sign-in scope list during the refresh-token exchange, change `oidc.scope_on_refresh` from its default `false` to `true` in `gateway.yaml`, on a gateway server running Claude Code v2.1.260 or later.